**`source.type` in List Workspace Rate Limits**

`source.type` tells you where a limit's `value` comes from in a response from the Claude API's List Workspace Rate Limits endpoint. It is `workspace` when a workspace-level override is stored. It is `organization` when no override is stored, so the organization's value applies. Limits marked `organization` are listed only when the request sets `include_inherited` to `true`.

```json
"source": {"type": "workspace"}
```

```json
"source": {"type": "organization"}
```